**The owner of our Claude app skimmed my eval inputs and said "mostly fine, but you're missing cancellations." Can I move on to grading and add those later?**

Not yet. Treat "mostly, but..." as unfinished: add the cancellation cases, show the set again, and proceed once the owner has looked and said yes. The sign-off covers three questions: whether the inputs represent what the app actually sees, whether obvious cases are missing, and whether any included cases don't matter. That approval is what makes the owner trust the final score. An eval built without it will run and produce a number, and that number tends to be ignored in practice.